The Archive Tunnel endpoint of the Claude Admin API (`POST /v1/organizations/tunnels/{tunnel_id}/archive`, beta and deprecated) is safe to retry. If the MCP tunnel named by `tunnel_id` is already archived, a repeated request changes nothing and returns the tunnel object. This safety covers repeats only. The first successful call is irreversible: it archives the tunnel's non-archived certificates, retires its hostname and invalidates its token.